Tomás, a student building his first agent, worries that it won't know what the dashboard's measurements are called and will stall after guessing a wrong name. He is following Anthropic's "Ship Your First Managed Agent" workshop in the anthropics/cwc-workshops repository, where an SRE agent investigates incidents on a fictional e-commerce stack that runs on mock data.

The workshop's `incident-triage-runbook` skill has a one-line note on this: "Ask `get_metrics` for a name that doesn't exist and it lists the ones that do." So `get_metrics`, the tool the agent asks for metrics, answers a wrong metric name with the list of valid names, and the agent can pick the right one from that list. The runbook itself names three metrics in its triage steps: `p99_latency_ms`, `error_rate` and `db_pool_utilization`.